**A teammate's pull request approves every paused tool call so our scheduled Managed Agents runs never stall. Reasonable shortcut?**

Reject that change. In Claude Managed Agents, the `auto` permission policy (Go SDK 1.72.0 or later) can pause a tool call until your application approves or refuses it. A scheduled run has no person looking at those requests, and the correct reply when nobody is watching is `deny`. Replying `allow` to every paused call is never the right pattern, whether the run is attended or not. The stall your teammate worries about is handled by `deny` too, since the paused call still gets an answer. Change the handler in the event loop that streams the session's events so that unattended runs send `deny`.